Rehearsing for overlapping incidents calls for the key people in incident response, including legal, communications, and the executives responsible for hard decisions. The exercise should stack five incidents into one week and add a case in which the compromised party is a key supplier or the organization's identity provider. Anthropic Cybersecurity Lead Michael Moore recommended this tabletop on December 18, 2026, and pointed teams looking for a starting point to CISA's tabletop packages and NIST SP 800-61 Rev. 3.